**Pre-release checklist for a long-running, streaming data assistant on the Claude API**

This checklist suits an application in which users upload spreadsheets, Claude runs code on them, and output streams to the screen across a long conversation.

**Code Execution tool**
- Confirm that user files reach the tool through file upload, which it supports.
- Decide whether to use container reuse, also supported, and test that path if so.
- Verify that the application handles the tool's responses.

**Fine-grained Tool Streaming**
- Enable it only if the interface benefits from showing tool inputs as they are written, and check its availability first.
- Feed the client a fragment of partial JSON and confirm that it copes.
- Repeat the test with invalid JSON. Handling both cases is the client's responsibility.

**Context Editing**
- Record the thresholds that were configured, since they determine when content is cleared.
- Make sure the team knows what gets cleared.
- Review the minimum-to-clear setting as a deliberate choice.
- Account for the feature's effect on the prompt cache if the application relies on caching.

**Compaction**
- Check that the model in production is among the supported models.
- Check that requests carry the required beta header, because Compaction depends on beta headers as well as on model support.
- Write down the trigger configuration and the ways Compaction can be triggered.
- Exercise it with streaming on. Compaction works with streaming, and that is the mode this application ships in.

Repeat the Compaction checks whenever the application switches models, because support is tied to the model.